**Q: My script runs on my laptop, where I installed everything ages ago. Do the instructions in my Agent Skill need to say anything about packages?**

They do. A Skill runs in a code execution environment rather than on your laptop, so don't assume a package is available. List each required package in `SKILL.md` and verify its availability against the code execution tool documentation.

A line such as "Use the pdf library to process the file" is a bad example because it assumes installation. Naming the package and its install command, such as `pip install pypdf`, makes the dependency explicit.

Verification matters because platforms differ. On claude.ai, Skills can install packages from npm and PyPI and pull from GitHub repositories. On the Claude API, there is no network access and no runtime package installation.